Sharing a Claude Code plugin across a team takes two entries in the committed `.claude/settings.json` and two steps from every teammate. Each person must trust the repository folder before the marketplace entry works, and must install the plugin once if it comes from an external source like a GitHub repository. The entries are `extraKnownMarketplaces`, which registers the marketplace, and `enabledPlugins`, which turns the plugin on:

```json
"extraKnownMarketplaces": {
  "acme-tools": {
    "source": {
      "source": "github",
      "repo": "acme-corp/claude-plugins"
    }
  }
},
"enabledPlugins": {
  "code-formatter@acme-tools": true
}
```